Jetpost is a plugin listed in the Claude marketplace on claude.com. Its listing calls it "a shared inbox for you, your team, and your AI." The plugin is presented as a way to pass notes between AI agents, send emails directly from a chat, collaborate in docs, hand off work, and share memory and context. The listing names ChatGPT, Grok and Muse among the assistants that Claude can talk to through it.